A user of the research agent in anthropics/claude-agent-sdk-demos who asks for a "one-pager", "key takeaways", a "stakeholder update" or a "management report" is using phrases that one of the agent's skills lists as activation triggers. The same list contains "executive summary", "executive briefing", "C-suite", "board presentation" and "leadership team". All nine phrases belong to the executive-briefing skill, which converts research findings into briefings for executives.